A code reviewer looking at a pull request that swaps in `claude-sonnet-5-6` has three things to scan for first: forced tool use, prefill and sampling parameters. Each can lead Claude Sonnet 5.6 to send back a 400 error. Those three are only examples, so a careful review also opens the guide for moving code from an earlier model to Claude Sonnet 5.6 and reads https://platform.claude.com/docs/en/models/sonnet-5-6/migration-guide#request-requirements. That part of the migration guide carries the heading "Request requirements," and it is where such settings are documented.